**Q: What kind of design advice does the research summary in the clinical-trial-protocol skill from anthropics/healthcare give?**

A: The research summary template in Anthropic's skill has a Study Design Recommendations heading with four items:

```markdown
## Study Design Recommendations
- **Suggested Study Type:** [RCT, single-arm, etc.]
- **Phase Recommendation:** [Phase 1, 2, 3, etc.]
- **Primary Endpoint Suggestions:** [Based on similar trials]
- **Sample Size Considerations:** [Preliminary thoughts]
```

Claude is asked to suggest a study type such as an RCT or a single-arm study, recommend a trial phase, and propose primary endpoints based on similar trials. The sample size item is limited to preliminary considerations. The skill's README also states that generated protocols do not substitute for professional biostatistician review.